A music school's scheduling software exports its lesson record format from a form builder, complete with extra annotations that the builder invented. The developer passes that export to Claude as the required reply shape and gets a 400 error on every attempt, however long the wait between tries.

The Claude API is rejecting the schema itself. Structured outputs do not support every schema feature, so the schema has to change. The developer should take out the unsupported features, read the error message, and delete any nonstandard keyword that it names.

Hand editing isn't always necessary for constraints. Most Claude SDK helpers can transform a schema that uses unsupported constraints, though not all of them do. A 429 or 529 error returned while a JSON output schema compiles is a separate case, and there the answer is to retry later.